Luis teaches an evening programming course and wants a quick inventory of which tools belong to which group in Anthropic's agent-sdk-workshop. He had started copying function names into a spreadsheet by hand.

The index he wants is `TOOL_CATALOG`, the Python dict at the bottom of `02-breakouts/_shared/tool_library.py`. Every key is a category name. Every value is a tuple of two items: that category's server, made with the Agent SDK's `create_sdk_mcp_server()`, and a list of the category's full tool names as strings.

```python
"notifications": (
    notifications_server,
    ["mcp__notifications__send_slack_message"],
),
```

In this example entry, `"notifications"` is the category, `notifications_server` comes first in the tuple, and the list holds one full name of the form `mcp__<category>__<tool_name>`. Luis can read the categories and their tools straight from the dict, and his students use the same structure when registering tools of their own.